**Troubleshooting Claude plugins in an organization**

*A plugin link says it isn't available.* A link made with "Copy link" in a plugin's Share dialog opens only for people the plugin has already been shared with. Ask the plugin's owner to share it with you, then open the link again.

*"Publish to org" doesn't appear on a plugin.* Publishing to the organization library exists on Team and Enterprise plans and covers plugins you uploaded or created in Customize. You can't publish one that was shared with you, came from a marketplace, or was installed from the organization's library. If you did create it, publishing may be turned off, so check with your organization owner.

*Claude refuses a repository when you add a marketplace.* A marketplace is a collection of plugins, and one can be added from Git through Customize > Plugins > "Add" > "Add marketplace" > Add from a repository, using a repository URL or `owner/repo` for GitHub. Repositories on github.com work, as do public ones on gitlab.com and bitbucket.org. An organization can limit which marketplaces may be added, and Claude then refuses a repository it doesn't allow. An Owner can tell you which sources are permitted.

*A plugin won't turn off.* On Team and Enterprise plans your organization can make a plugin required. Required plugins can't be turned off or removed, and Claude Code can't disable them either. A plugin that was only installed by default can be turned off.

*A colleague sees plugins that you don't.* On Enterprise plans, an admin may customize plugin availability per group, so catalogs can differ. Your group's plugins appear in chat, Cowork and Claude Code sessions signed in with the same Claude account.